**How does an accepted risk on an automatic control show up in Compliance API security posture results?**

It depends on whether the automatic check is failing. With a failing check and an Accepted risk attestation in effect, the attestation object is shown, the status is `failed_check_accepted_risk`, and the rating is `passed`. This excerpt of a control illustrates it:

```json
"id": "directory_sync_enabled",
"status": "failed_check_accepted_risk",
"rating": "passed",
"current_value": "Off",
"desired_state": "On"
```

While the check passes on the value that was accepted, `attestation` is `null`. The status is then the one the check itself gives, and the rating is still `passed`. So an accepted risk can exist on a passing automatic control without appearing in the response.